An irrigation planner for orchards pins old model IDs in two config files. In one, `claude-opus-4-6` guides the working model, and in the other `claude-sonnet-4-6` does. The maintainer wants to know how far the working models can be upgraded before those pins stop being accepted.

In the Claude API advisor tool (beta), the working model is the executor (request `model`) and the guiding one is the advisor (tool `model`). These two advisors have the fewest valid pairings of all:

- `claude-opus-4-6` is accepted only by `claude-haiku-4-5`, `claude-sonnet-4-6` and `claude-opus-4-6` executors.
- `claude-sonnet-4-6` is accepted only by `claude-haiku-4-5` and `claude-sonnet-4-6` executors.

An upgrade to `claude-haiku-5-5` or `claude-sonnet-5` already falls outside both lists and returns `400 invalid_request_error`. The maintainer should change the advisor along with the executor. `claude-opus-4-8`, for example, is valid for both of those newer executors.